**Who exactly am I granting access to in the KMS key policy for Claude Platform on AWS? An IAM role ARN from Anthropic?**

The grant goes to an AWS service principal, `aws-external-anthropic.amazonaws.com`. In a key policy for customer-managed encryption keys (CMEK) on Claude Platform on AWS, it appears under the `Service` key:

```json
"Principal": {
  "Service": "aws-external-anthropic.amazonaws.com"
}
```

This principal is what gets access to your AWS KMS key, so be strict about where the name comes from. Use only the name that Anthropic publishes in its documentation for this setup, and never one that arrives by email or chat. Keep the `aws:SourceArn` condition on the statements that name this principal as well, since every organization on Claude Platform on AWS shares it.